**Legal is asking which agreement applies if we ship the "customer pays for Claude" OAuth flow, and engineering is asking whether the API might shift under us. Answers?**

For legal: Claude Platform OAuth, which includes the Linked billing flow, is a Beta Service. It's provided under the agreement you have with Anthropic, for example the [Commercial Terms of Service](https://www.anthropic.com/legal/commercial-terms), together with the [Service Specific Terms](https://www.anthropic.com/legal/service-specific-terms).

For engineering: yes, it can shift. This is prerelease software, and its endpoints, parameters and behavior are all subject to change while the beta runs. Anthropic also warns that it might not be suitable for production use, so weigh that before real customers depend on the flow.